**Design note: what is fixed and what is yours in Claude's text editor tool**

Other tools on the Claude API come with an input schema, a developer-written description of the parameters that Claude may send. The text editor tool, which lets Claude view and edit text files, works differently. It is schema-less from the developer's side: the schema is built into Claude's model, so you supply none, and you cannot change it.

The declaration is therefore short. With Claude 4 and later models, a Messages API request from the Python SDK needs only a type and a name:

```python
tools=[{"type": "text_editor_20250728", "name": "str_replace_based_edit_tool"}]
```

Because the input shapes are fixed, the application adapts to them. An edit arrives in a response with `stop_reason: "tool_use"`, as a `tool_use` block that has an `id`, the name `str_replace_based_edit_tool` and an input like this one:

```json
{
  "command": "str_replace",
  "path": "primes.py",
  "old_str": "    for num in range(2, limit + 1)",
  "new_str": "    for num in range(2, limit + 1):"
}
```

A Python handler such as `handle_editor_tool(tool_call)` picks out the two common fields with `tool_call.input.get("command", "")` and `tool_call.input.get("path", "")`. A `match command:` statement then routes to four branches: `"view"` returns what a file contains, `"str_replace"` swaps text, `"create"` makes a new file, and `"insert"` adds text at a location.

A built-in schema does not remove the need for checking. The values in each call lead to real file operations, so the implementation should validate all inputs before acting on them, which guards against unintended changes.